**How to tell whether your event store is complete**

A team that streams attestation activities into a security information and event management (SIEM) system cannot judge completeness from that system alone. An activity may still be on its way, since the Compliance API's Activity Feed can deliver late, and asking the Security posture endpoint about the past does not work because it keeps no history. Each can therefore show a change the other lacks. The remedy is the daily check of stored Security posture events against current results, which is needed only when you do more than report current results.